**Q: Our team likes to collect extra measurements in case they turn out useful later. I assumed the FDA template in Anthropic's clinical-trial-protocol skill encourages that. Does it?**

It doesn't. The FDA clinical protocol template in the anthropics/healthcare repository says, in Section 3 Objectives and Endpoints: "Data points collected in the study should support an objective or have a regulatory purpose." A measurement that does neither falls outside that guidance. The template draws a planning consequence from this rule: the amount of data needed to support the study's objectives should be given careful consideration prospectively, meaning while the trial is being designed and before the data are gathered.